Anthropic's TypeScript reference custom tool loop is the starting point for a Claude Managed Agents (beta) client that real users rely on, whenever a tool call can need approval or last more than 325 seconds. It works out the state of every call from the session's own events, which lets it reconnect or restart, answer calls side by side and retry failed sends. One consequence needs planning: if the process dies while a tool is running, that tool runs again after the restart, so each tool must be safe to repeat.